When a support agent joins a customer's form through Zoom co-browsing, the customer should have given consent before the session begins. Fields should start out masked, meaning hidden from the agent, and be unmasked only when that is absolutely necessary. The form should also display clear indicators wherever a field is masked. These three recommendations make up the "Privacy First" practice in the Zoom plugin's Form Completion Assistant use case, published in anthropics/knowledge-work-plugins.